**I want to send a fix to Anthropic's claude-tag-plugins repo. Do I have to sign anything first?**

You need to sign before the pull request can be merged. The GitHub repository anthropics/claude-tag-plugins holds plugins for @claude that connect the agent to common SaaS services, and each service is packaged as its own plugin. Its CONTRIBUTING.md requires every contributor to sign Anthropic's Contributor License Agreement (CLA) before the maintainers merge their pull request. You don't have to find the agreement on your own: the first time you open a pull request, a CLA bot leaves a comment on it with instructions for signing.